The Claude Code team's example prompt for a proactive loop, a loop triggered by an event or schedule with no human in real time, combines `/schedule`, `/goal` and a workflow. It polls a feedback channel hourly, sets a completion condition for each run, and has competing fixes reviewed by a judge:

```
/schedule every hour: check #project-feedback for bug reports. /goal: don't stop until every report found this run is triaged, actioned, and responded to. When fixing a bug, use a workflow to explore three solutions in parallel worktrees and have a judge adversarially review them.
```